**Letting Claude recover from a failed MCP tool call**

So that Claude can fix a mistake and retry, the TypeScript MCP (Model Context Protocol) tutorial client, docs version 2026-07-28, reports two kinds of tool failure to it as failed tool results. In the first kind, the tool runs and fails; the call to `callTool` still returns, and its result carries `isError`. In the second kind, the server turns the call down or the output breaks the tool's output schema; nothing is returned, and the client catches a thrown `ProtocolError`.